Upgrading from one Mythos version to the next on AWS also means switching routes if the application adjusts effort partway through conversations. No AWS route lists both versions for that beta capability, known as per-message effort in the Messages API. Claude Platform on AWS has no Mythos model on its list at all. The route for Claude Mythos 5.2 is Amazon Bedrock (`bedrock-runtime`), whereas Claude Mythos 5.1 is found on the listing called Amazon Bedrock.